A keyboard-only user who needs one more shape, note, text layer or artboard in a design can get it by asking Claude, for example with "Add a new artboard." The request is needed because putting any of these four items on the canvas by hand requires a mouse or trackpad. Claude Design, the feature where Claude builds visual work beside a chat, lists this known limitation as adding to a design with a keyboard.